Geography affects whether a customer can get Claude Fable models when Claude is used through AWS AI Factories. Because that access varies from place to place, a team that wants to know what applies to its own location needs to ask for details. The people to ask about Claude Fable models on AWS AI Factories are the members of the team's Anthropic account team.